**Merchkit: A Product Catalog Plugin for Claude**

Merchkit appears in the Claude marketplace as a plugin. Its listing describes it as an AI-Native product catalog built for agentic commerce and places it under the heading "PIM / PXM / Product Feed / Agentic Commerce Optimization." The central claim of the listing is that once Merchkit is connected to Claude, a user works on the live catalog in conversation, with no exports, no spreadsheets and no switching between tabs.

The intended users, according to Merchkit's listing, are ecommerce teams at brands, distributors or retailers. These teams manage between 500 and 5M SKUs and sell across marketplaces, retail partners and AI shopping surfaces.

Three of the plugin's capabilities concern the quality of product data. The first is search and inspection. A user can find products and data gaps by SKU, by attribute value or by missing data, and that search extends across products, variants, images, vendors and categories.

Enrichment is the second. The plugin creates and updates products and attribute values, either one at a time or in bulk. Merchkit's listing says Claude can fill the gaps that make products invisible to shoppers and AI agents.

The third capability is the channel readiness audit, where a channel is a place the user sells. For Wayfair, Amazon, Google Shopping or any other channel the user sells on, the plugin shows exactly which attributes a product is missing, together with the specific issues to fix.